**Q: I'm an admin and want to see which of our Claude projects actually get used. Is there an API for that, and what do I need to call it?**

Yes. The beta Claude API endpoint Get Project Usage, `GET /v1/organizations/analytics/projects`, returns activity metrics for each project on a given day. Rows are sorted by project ID by default, and results are paged with a cursor. There are two prerequisites: your organization must be on a Claude Enterprise plan, and your API key must have the `read:analytics` scope. The endpoint reports projects in the new projects experience only.

```bash
curl https://api.anthropic.com/v1/organizations/analytics/projects \
    -H 'anthropic-version: 2026-10-21' \
    -H "Authorization: Bearer $ANTHROPIC_API_KEY"
```